# Briefing: external tools and the productivity plugin

**Subject.** The productivity plugin in Anthropic's knowledge-work-plugins GitHub repository, and how it draws on outside data.

**Where tasks live.** The plugin keeps tasks in a markdown list named `TASKS.md`, which Claude reads, writes and executes against. Users add tasks in natural language. Claude tracks their status, triages stale items and syncs with external tools.

**What ships with the plugin.** The README lists included MCP connections, the links between the plugin and outside tools, in five categories:

| Category | Tools | Purpose |
|---|---|---|
| Chat | Slack | Team context and message scanning |
| Email and calendar | Microsoft 365 | Action item discovery |
| Knowledge base | Notion | Reference documents |
| Project tracker | Asana, Linear, Atlassian, monday.com, ClickUp | Task syncing |
| Office suite | Microsoft 365 | Documents |

Microsoft 365 appears twice, once for email and calendar and once as the office suite. The project tracker category names five tools.

**How syncing is triggered.** The `/update` command syncs from external tools if applicable. The same command triages stale items and checks the plugin's workplace memory for gaps.

**Whether connections are required.** They are recommended rather than mandatory. The README advises connecting communication and project management tools for the best experience, and says that without them, tasks and memory are managed manually.

**Where to look for more.** The plugin's `CONNECTORS.md` file covers three needs. It lists alternative tools in each category, it is the place to look up unfamiliar placeholders, and it is where a user checks which tools are connected.